**When hand-rolling message threads, should I append the user's message to my history before or after calling the API?**

After, and only if the call succeeded. With message threads on the Claude Messages API (beta `message-threads-2026-08-12`), your local history is what you resend when a thread can't be continued. A replay sends `history + new_messages`, so messages appended early would appear twice. Once you have a successful reply, do three things in Python:

```python
history.extend(new_messages)
history.append({"role": "assistant", "content": reply.content})
previous_id = reply.id
```

The first two lines save this turn's input and Claude's answer. The last stores the id that the next continue request sends as `previous_message_id`. Skip all three for a reply whose `stop_reason` is `"refusal"`, which stays out of the history.